Moving a service onto Compute Engine, GKE, or Cloud Run takes no extra credential code for Claude Models on Google Cloud (Anthropic managed). Because any source that Application Default Credentials support will work, the SDK client automatically authenticates as the service account attached to the workload. Other Google mechanisms carry over too: set up service account impersonation or Workload Identity Federation the same way as for any other Google Cloud API.